The Zoom Chatbot API, which sends Zoom Team Chat messages as a bot, has these key characteristics according to the Zoom Plugin's API Selection Guide. Messages go to:

```
POST https://api.zoom.us/v2/im/chat/messages
```

Authentication uses the Client Credentials grant. The scope is `imchat:bot`, which is added automatically, and messages are formatted as rich cards with components.